**Q: What are the rules for how code should be presented in an Anthropic Cookbook notebook?**

The cookbook-audit skill in anthropics/claude-cookbooks, used when reviewing notebooks, gives five. Every code block should be preceded by explanatory text. After the code runs, the notebook should say what was learned. Comments should explain why rather than what, supported by meaningful variable names. The model name goes in a `MODEL` constant at the top. Credentials are handled with `dotenv.load_dotenv()` instead of `os.environ`. The last two look like this:

```python
dotenv.load_dotenv()
MODEL = "claude-sonnet-5-5"
```

Among its setup anti-patterns, the skill lists this form as one to flag:

```python
os.environ["API_KEY"] = "your_key"
```